**New to this: what do I actually send to make a tool call async?**

You send a running result as the first result for that call. In the Claude API, on a model that supports async tools, it's a normal `tool_result` block with a `status` of `running`:

```json
{
  "type": "tool_result",
  "tool_use_id": "toolu_01",
  "content": "Started job 12. The tests are still running.",
  "status": "running"
}
```

Two limits apply. The call has to be to a custom tool, as no other kind can be async. And if Claude's response contained further calls, the usual rule holds: their results go in the same message as this block. Your request also needs the wait tool (`wait_20261101`) in `tools` once `messages` contains a running result.